**Q: New to Claude Code here. I changed something in the settings menu by mistake, so I hit Escape to cancel, but the change stuck. Why?**

Escape doesn't act as a cancel key in that panel. Claude Code applies each setting as soon as you change it, so Escape closes the panel with your changes already saved.

The naming can mislead. In the `Settings` keybinding context, Escape runs `confirm:no`, an action reused from the `Confirmation` context that covers permission and confirmation dialogs. In Settings, `confirm:no` closes the panel rather than declining. Enter and Space run `select:accept`, reused from the `Select` context, which changes the selected setting or opens its submenu. To reverse your mistake, reopen the menu and change that setting back.